Citation provision relevance is a task metric with two parts: the frequency with which a Claude support chatbot offers links or sources, and the relevance of what it offers. The suggested target is 80 percent, and the base for that figure is limited. It counts interactions where additional information could be beneficial, not all interactions, so Claude should supply relevant sources in 80 percent of those cases.